Before changing caching, effort or model choice in a Claude API project, three questions need answers. Which code is being optimized? How will anyone know that quality survived the change? What does a completed task cost right now? These correspond to scope, quality bar and baseline cost per task. Whatever the request and repository leave unanswered is put to the developer instead of being assumed. Settling these questions is the opening stage of the `/claude-api cost-optimize` workflow, known as Step 0.